**Forum thread: "How do I see only my app's tokens in our Claude organization?"**

**devon_k:** We have a dozen teams in one organization. I want daily token counts for my Messages API service without running up the bill.

**mara:** The Usage and Cost Analytics API won't add token spend: its requests fetch reports, and no model runs. You need a credential for it, and which one depends on your organization type and platform. Individual accounts have none and fall back to reading their code. Start here:

```
GET /v1/organizations/analytics/usage?group_by[]=model&time_bucket_width=1d&starting_at=<UTC midnight>&ending_at=<UTC midnight>&limit=1000
```

Remove `time_bucket_width` if you'd like one row per model for the entire range.

**devon_k:** The numbers look far too big.

**mara:** They include Claude Code and Console use across the organization. Add `products[]=messages_api` here and on `/cost`; `message_batches_api` and `managed_agents_api` are the other choices. Keep an unfiltered run for comparison, because the filter drops rows with no product and anything attributed to a different product.

**devon_k:** Smaller now, but other teams use the Messages API too.

**olu:** Try `group_by[]=api_key_id` or `group_by[]=workspace_id` to see how traffic divides (`service_tier` and `context_window` are also valid dimensions). Then restrict with `api_key_ids[]` or `workspace_ids[]`. On Claude Enterprise, splits by key, workspace and service tier don't exist.

**devon_k:** We're not on Enterprise, but four services use my key.

**olu:** Then the key filter returns four services mixed together. It isolates a project only when that project already has a key or workspace to itself, so set that up before measuring.